Visitors at a science museum kiosk ask Claude about exhibits, and every failure shows the same "Something went wrong" screen. Staff can't tell a dropped Wi-Fi link from a busy afternoon of too many requests.

The Claude API Python SDK raises distinct exceptions for these cases. Put the entire `with client.messages.stream(...)` block inside `try`, then catch three classes in this order: `anthropic.APIConnectionError` for a lost connection, which calls for a retry; `anthropic.RateLimitError`, which calls for waiting before a retry; and `anthropic.APIStatusError` for other API errors, with the status in `e.status_code`.

```python
try:
    with client.messages.stream(
        model="claude-opus-5-6",
        max_tokens=64000,
        messages=[{"role": "user", "content": "How does a Foucault pendulum work?"}]
    ) as stream:
        for text in stream.text_stream:
            print(text, end="", flush=True)
except anthropic.APIConnectionError:
    print("\nConnection lost. Please retry.")
except anthropic.RateLimitError:
    print("\nRate limited. Please wait and retry.")
except anthropic.APIStatusError as e:
    print(f"\nAPI error: {e.status_code}")
```